To keep credentials out of source files, the author of a subtitle-translation pipeline wrote a small loader that parses a settings file and feeds values into the client for Claude in Microsoft Foundry. The loader has to be maintained in both TypeScript and C#.

The Foundry client in Anthropic's SDKs already reads its settings automatically from environment variables when they are defined:

```bash
export ANTHROPIC_FOUNDRY_API_KEY="your-key"
export ANTHROPIC_FOUNDRY_RESOURCE="example-resource"
```

`ANTHROPIC_FOUNDRY_API_KEY` holds the API key and `ANTHROPIC_FOUNDRY_RESOURCE` the Foundry resource name. A third variable, `ANTHROPIC_FOUNDRY_BASE_URL`, takes a full base URL such as `https://example-resource.services.ai.azure.com/anthropic/` as an alternative to the resource name. That alternative works in every SDK except C#, so the key plus the resource name is the pair that suits both halves of this pipeline.